**Q: While cleaning up after a database restore on self-hosted Claude Managed Agents, a session won't let me archive it. Should I interrupt it and try again?**

Pause its agent instead. A `running` session refuses both archive and delete, and an `idle` session that has a queued message can refuse the archive. Pause the session's agent, wait until the agent is `paused`, and retry.

Interrupting carries a risk: the agent can answer a queued message again.

You may be pausing that agent purely for cleanup. If you read the list of paused agents before the restore, and you neither noted nor archived this agent, unpause it after the last archive and delete.